**Claude Code is conversational**

Claude Code works as a conversation: you start with what you want and then refine. An opening prompt can be brief:

```text
Fix the login bug
```

Claude investigates and tries something. If the result misses, reply with a correction, and Claude adjusts its approach:

```text
That's not quite right. The issue is in the session handling.
```

A first attempt that isn't right calls for iterating, not starting over.